**Following changes to recurring Claude Code Security scans**

Setting a recurring scan schedule on a Claude Code Security project and replacing an existing one produce the same Compliance API activity. It reports the `cadence` as a string along with the `scan_project_id`, under the type `claude_code_security_scan_schedule_updated`. Removing a schedule is logged separately, with the affected `scan_project_id`, as `claude_code_security_scan_schedule_deleted`. Both types are returned by `GET /v1/compliance/activities`.